Zoom Mail's Drafts endpoints number six in the granular OAuth scopes reference of the Zoom plugin, in Anthropic's knowledge-work-plugins repository, and each has its own scope. Creating a draft uses `email:write:draft`, getting one uses `email:read:draft`, and listing emails from the draft folder uses `email:read:list_drafts`. Updating a draft uses `email:update:draft`, deleting one uses `email:delete:draft`, and sending one out uses `email:write:send_draft`. All six are also listed with an `:admin` suffix, for example `email:write:send_draft:admin`.